**Worked example: parallel research with a lead agent and subagents**

Anthropic's article "Building multi-agent systems: When and how to use them" (January 23, 2026) shows parallel research in Python. A lead agent plans the work, and subagents, which are separate LLM instances, each investigate one facet of the question.

```python
import asyncio
from anthropic import AsyncAnthropic

client = AsyncAnthropic()

async def research_topic(query: str) -> dict:
    # Lead agent breaks query into research facets
    facets = await lead_agent.decompose_query(query)

    # Spawn subagents to research each facet in parallel
    tasks = [
        research_subagent(facet)
        for facet in facets
    ]
    results = await asyncio.gather(*tasks)

    # Lead agent synthesizes findings
    return await lead_agent.synthesize(results)

async def research_subagent(facet: str) -> dict:
    """Each subagent has its own context window"""
    messages = [
        {"role": "user", "content": f"Research: {facet}"}
    ]
    response = await client.messages.create(
        model="claude-sonnet-5-5",
        max_tokens=4096,
        messages=messages,
        tools=[web_search, read_document]
    )
    return extract_findings(response)
```

The function runs in three stages. `lead_agent.decompose_query` splits the query into facets, `asyncio.gather(*tasks)` runs one `research_subagent` per facet concurrently, and `lead_agent.synthesize` merges the results. Every subagent starts from a fresh message list, calls `claude-sonnet-5-5` with `max_tokens=4096` and the tools `web_search` and `read_document`, and hands back only its extracted findings.

The wider coverage has a price. Anthropic reports that multi-agent systems typically consume 3 to 10 times more tokens than a single agent on an equivalent task, because each agent needs its own context, agents exchange coordination messages, and results must be summarized when they pass between agents.

Time is affected as well. Running the subagents concurrently is faster than doing the same work one piece after another, yet the article says multi-agent systems often take longer overall than single-agent ones because total computation grows so much. Anthropic states that "the primary benefit of parallelization is thoroughness, not speed": parallel agents cover more of a large information space, or more angles of a complex question, than one agent confined to its context limits.